**Q: I'm new to mods. I have the JavaScript for a Claude Code message style. Where do I put it so the Desktop app uses it, and how do I undo it?**

Pick a directory such as `~/.claude/skills/bubbles/` and save three files in it: your code as `hooks/register.js`, the manifest as `.claude-plugin/plugin.json`, and `hooks/hooks.json`, which points to the code. If you copy the last two from a mod named `first-mod`, change that name to `bubbles` in both.

Turn off any other mod that calls `$.theme.set`, because each call replaces the whole theme. Then start a new local session in the Code tab and send a message. The Code tab needs Claude Code v2.1.329 or later.

To remove the style, move `~/.claude/skills/bubbles/` out of `~/.claude/skills/` and start a new session.